**A successful response can hide dropped Claude Mythos reasoning**

No error appears when a conversation is sent back from Claude Mythos 5.2 to Claude Mythos 5. The request completes, yet the older model works without the newer model's reasoning, since it can't read Claude Mythos 5.2's thinking blocks and the API removes them. Going forward costs nothing of the kind: a conversation begun on `claude-mythos-5` retains its reasoning on `claude-mythos-5-2`, the model available to organizations that Anthropic has verified.